To decide whether a team is ready to ship, release or cut a version, the Quality Supervisor plugin for Qase can deliver a go / no-go assessment backed by evidence. The assessment applies to a release scope in Qase, which takes one of three forms: a milestone, a test plan or a set of runs. On the Claude marketplace page, this component is called `assessing-release-readiness`.